**When the person who approved an app leaves the customer's organization**

Support teams may be asked whether a customer has to approve an app again after the original approver departs. On Claude Platform, that departure does not end the link, because ownership sits with the customer's entire Claude organization. The person who clicked **Link and authorize** acted for the organization and does not personally hold the result. This organization-wide link is the Linked billing connection, a beta feature through which the customer's organization pays for the app's Claude API usage.